GitHub authentication for Claude Code cloud sessions gives a session the repository access it needs to clone code and push branches. There are two methods. The first is authorizing the Claude GitHub App during web onboarding. The second is running a command in the terminal that sends the local `gh` CLI token to the user's Claude account:

```
/web-setup
```

On Team and Enterprise plans, that command is hidden until an Owner turns on the **Quick setup** organization setting, which is off by default.